**Upgrade runbook: taking a compacting Python app from Claude Sonnet 4.6 to Claude Opus 5.6**

This runbook applies to an app that uses threshold compaction, the beta Messages API feature in which the API summarizes older context when input tokens reach a threshold.

**Step 1: Confirm the current model.** Supported 4-series IDs are `claude-sonnet-4-6`, `claude-opus-4-6`, `claude-opus-4-7`, `claude-opus-4-8` and `claude-haiku-4-5-20251001`. This app starts on `claude-sonnet-4-6`.

**Step 2: Confirm the target.** Outside the 4-series, the feature supports:

- Opus: `claude-opus-5`, `claude-opus-5-5`, `claude-opus-5-6`
- Sonnet: `claude-sonnet-5`, `claude-sonnet-5-5`, `claude-sonnet-5-6`
- Haiku: `claude-haiku-5-5`
- Fable: `claude-fable-5`, `claude-fable-5-1`, `claude-fable-5-2`
- Mythos: `claude-mythos-5`, `claude-mythos-5-1`, `claude-mythos-5-2`, `claude-mythos-preview`

The target, `claude-opus-5-6`, is listed.

**Step 3: Review the output limit.** A request's `max_tokens` also bounds the summary. Summaries from Claude Opus 5.6 are long, so that model needs 16,000 or more. At `xhigh` or `max` effort, the floor becomes 64,000 and the response should be streamed.

**Step 4: Update the call.**

```python
client = anthropic.Anthropic()
messages = [{"role": "user", "content": "Review my budget spreadsheet plan"}]

response = client.beta.messages.create(
    betas=["compact-2026-01-12"],
    model="claude-opus-5-6",
    max_tokens=16000,
    messages=messages,
    context_management={"edits": [{"type": "compact_20260112"}]},
)
messages.append({"role": "assistant", "content": response.content})
```

The final line stores the assistant turn in full, which preserves any `compaction` block (the block holding the summary).

**Step 5: Verify by reading, not by counting errors.** When the limit is too low, the summary may be truncated or missing and the API raises no error. Open a few summaries and check that they are complete.

**Step 6: Repeat for sibling services.** Search Java and PHP code for `maxTokens`, and C# and Go code for `MaxTokens`.